**Q: I thought Claude Code only started in auto mode on certain subscriptions like Pro or Max. Is that still true?**

Only for older versions. With Claude Code v2.1.283 or later, auto mode is the built-in starting permission mode for interactive terminal sessions and VS Code sessions on every plan and every provider. On earlier versions, it's the built-in starting mode only on Pro, Max, Ultra, and Team plans.

Auto mode is the permission mode in which a classifier model reviews actions instead of prompting you. Your account still has to meet its requirements, including a supported model, and administrators on Team and Enterprise can turn it off. You can change a running session's permission mode at any time, for example with `Shift+Tab` in the CLI.